**Which session field answers which question**

Common questions about a running agent instance in Claude Managed Agents map to fields of one object. Which files, repos and memory stores are attached? See `resources`. What configuration and environment apply? Read `agent` and `environment_id`. Is it `running`, `idle`, `rescheduling` or `terminated`? Check `status`. Was a spend cap set at creation? Look at `budget`. When was it created, updated or archived? ISO 8601 values sit in `created_at`, `updated_at` and `archived_at`, the last being nullable. Alongside these are `id`, `title`, `metadata`, `usage` and `stats`. This is the session object, whose `type` is always `"session"`.